"Open the manual for my camera" is a typical message in a photography help app, and it never comes with a link. The developer has been maintaining a lookup table from product names to addresses by hand.

On the Messages API, enabling the web search tool together with the web fetch tool handles this. Web fetch can only retrieve URLs that already appeared in the conversation, and previous web search results count as an allowed source. When a user names a specific page or document without a URL, `claude-opus-5-6` uses web search to locate it and then fetches the result. Given "read the README from the anthropics/anthropic-sdk-python repository", for example, it finds the page first and reads it second. Both tools go in the request:

```json
{
  "tools": [
    { "type": "web_search_20250305", "name": "web_search" },
    { "type": "web_fetch_20250910", "name": "web_fetch" }
  ]
}
```